**We've managed Pinterest accounts for years. My understanding is that the budget skill in Pinterest Ads Optimizer - Automations.app adjusts spend on its own when pacing drifts. Correct?**

No, it does not change spend. The pinterest-ads-budget-pacing skill does two things, according to the plugin's listing in the Claude marketplace: it reviews Pinterest Ads budget pacing, meaning the rate at which a budget is being spent, and it proposes capped budget scenarios. The listing's wording is "Review Pinterest Ads budget pacing and propose capped budget scenarios without changing spend." The scenarios are proposals with a cap on them. This matches the plugin as a whole, whose 12 Pinterest Ads skills are described as read-only.